**Q: Three gripes about our coding agent on Claude Fable 5.2: it notes bugs and walks past them, it goes quiet for ages, and it spawns helpers for tiny jobs. One root cause?**

Anthropic's prompting guidance for Claude Fable 5.2 treats these as three symptoms, each with its own fix.

1. When a coding agent reports problems and leaves them, say who owns the code. The same fix applies if the agent copies existing code.
2. When long agentic turns look silent, keep users informed during those turns.
3. When sessions start more subagents (your "helpers") than the task needs, set expectations for subagents.

Apply any system prompt or tool description edits to new conversations only. A resumed conversation can fail the prefix check after such a change, which returns a 400 error.